# Which Claude Tag sessions use an environment set by channel name

In Claude Tag, a channel rule pairs a Slack channel-name pattern with one or more bundles of access, and it may also name a self-hosted environment, where sessions run on your own runners. A matching name is necessary for that environment to apply, but several conditions narrow it further.

The first is time. Only new sessions use the rule's environment, and a session already running keeps the one it started on. When a channel is renamed, its later sessions follow whichever rules fit the new name.

The second is the kind of conversation. Slack Connect channels, direct messages, group DMs, and channels where a guest's presence puts Claude on channel-only access all skip the rule's environment. Claude posts no notice when this happens.

The third is precedence. A channel's own **Environment** setting comes before any rule. For a public code channel, a Slack channel dedicated to one piece of work, the setting of the channel it was started from also comes first. A workspace or **Slack** page environment that has been deleted or is limited to some members isn't replaced by a rule either.

Routines divide into two groups. One that Claude created in Slack can't start a new session on the rule's environment, so its run waits without a notice, and matching channels should be checked for these beforehand. Any other routine uses the rule's environment unless it has its own.

Sessions that do land on your runners may lose some access, since connectors in the rule's bundles might not work there. A self-hosted Agent Proxy makes the connectors it supports usable. Federated connections remain unavailable even with the proxy, because they need an Anthropic-hosted environment.